The Quality Register page in the Claude for Manufacturing plugin follows a fixed order after its opening banner. First come header counts for open, overdue and awaiting approval, each printed from the stored records with example rows below it. Second is the open items table. Third are the recurrence and supplier-caused flags. Last are the closed items, shown with their close date inside a collapsed `<details>` section. The records behind the page are nonconformance reports (NCRs) run through the plugin.